**Short version please: tool use on the Claude API, estimating cost from code. Which questions?**

Three of them:

1. How many tokens do the tool schemas take?
2. Does every request need every tool?
3. Do bulky tool results accumulate as the loop goes more turns deep?

The first two concern the tool definitions sent with requests. An application that attaches its whole tool set to requests that use one tool shows up under the second question. The third concerns the agent loop: note how many turns it runs, then check whether large results, such as a long file that a tool returned early on, stay in the context across later turns.